# Review notes: runbook step for checking a Claude Desktop SSH time limit

The runbook under review covers a Linux host where root has written a 60-minute unattended limit (the time that remote servers and their Claude Code engines may run with no Claude Desktop connection) to `/etc/claude-desktop-ssh/settings.json`. Its verification step says to run this command right after writing the file and to treat empty output as success:

```bash
for log in ~/.claude/remote/run/*/remote-server.log; do echo "$log"; grep '\[Server\].*claude-desktop-ssh/settings.json' "$log" | tail -n 1; done
```

**The command is right; the timing is wrong.** Someone must first connect once from Claude Desktop and wait a minute. State also that the SSH user runs it, in a terminal on the host.

**Describe the output.** Per device that has connected, the loop shows the last line that the device's remote server logged about the file. Add a warning to ignore lines older than the file.

**Name the passing result.** The limit is in force for a device when its line includes `sets an unattended limit of 60 minutes`.

**Empty output is not a pass.** A log with no matching line belongs to a remote server from a Claude Desktop version earlier than 6.6395.0, and that server ignores the file. Updating the device doesn't fix this at once: the old server continues to run until Claude Desktop replaces it at a later connection, or until you end it.

**Cover the case where the limit already fired.** The line `nobody has used this helper` shows that the limit ended that remote server. After a reconnection it has to be looked up in `remote-server.log.old`, which this loop doesn't read.